**How do I find out whether authentication with the Zoom Meeting SDK for Windows succeeded?**

Write a listener class that derives from `IAuthServiceEvent`. The result arrives in its `onAuthenticationReturn(AuthResult ret)` method, and `AUTHRET_SUCCESS` means authentication worked. The partner-built Zoom plugin's Windows Meeting SDK skill, in Anthropic's knowledge-work-plugins repository, handles it this way, where `onAuthComplete` is a function pointer passed to the listener's constructor:

```cpp
void onAuthenticationReturn(AuthResult ret) override {
    if (ret == AUTHRET_SUCCESS && onAuthComplete) {
        onAuthComplete();
    } else {
        std::cout << "Auth failed: " << ret << std::endl;
    }
}
```

In the skill's example, that completion callback prints a success message and goes on to join the meeting.